In mid-September 2024, a security engineer read about Anthropic's new plan for organizations and had two questions. Could she trace what happened in the system, and could she automate adding users rather than doing it by hand?

Anthropic's announcement of the Claude Enterprise plan on September 10, 2024 listed a feature for each need, but both were still to come. Audit logs trace system activities for security and compliance monitoring, and Anthropic said they "will be available in the coming weeks." System for Cross-domain Identity Management (SCIM) automates user provisioning and access controls, and Anthropic said SCIM would also be available in the coming weeks. Her planning at that date had to treat both as announced features with availability still ahead.